**Moving cache markers each turn**

*We slide our `cache_control` marker to the newest message on every Claude API request. A colleague insists this counts as editing history and will invalidate replayed thinking. Should we freeze the markers?*

Your colleague is mistaken, and you can keep sliding them. The preserved-thinking prefix check, which confirms that the conversation ahead of a replayed `thinking` block is unchanged, disregards `cache_control` markers. You can add one, move one from an old message to a new one, or remove one, anywhere in the request, without affecting the check. If you are diffing consecutive request bodies to find out why thinking blocks stopped verifying, filter out `cache_control` differences and look at the remaining changes.